Getting the ID of the first message batch in a Claude API listing takes an index into the returned page:

```ruby
anthropic = Anthropic::Client.new
page = anthropic.messages.batches.list(limit: 20)
puts(page.data[0].id)
```

Printing the IDs from all pages manually with the Anthropic Ruby SDK takes a loop that exits once no further page exists:

```ruby
loop do
  page.data&.each { |batch| puts(batch.id) }
  break unless page.next_page?
  page = page.next_page
end
```

In both snippets, the current page's items come from `page.data`.